Hannah runs a small online plant shop and maintains its website with Claude Code. Weeks ago she had a shipping rule saved to her assistant's memory. The rule has since changed, and she wants the outdated version gone.

The Cognee Memory plugin, which gives Claude Code a Cognee knowledge graph memory, has a component for this named `cognee-forget`. It removes data stored in Cognee memory, and it is meant for moments when the user asks to forget, delete or remove something from memory.

The description of `cognee-forget` gives two example requests in plain language: "forget what we talked about tennis" and "delete that from memory". Hannah can phrase hers the same way and ask to forget the old shipping rule. To keep the new rule, she can use `cognee-remember`, which stores data permanently in the knowledge graph.